# Bundle Domains in Claude Tag

A Bundle Domain is a network rule that belongs to a Claude Tag Bundle. It either allows or blocks requests in the sessions that can use that Bundle. Organizations create one through a beta endpoint of the Claude API called Create Bundle Domain:

```
POST /v1/organizations/claude_tag/bundles/{bundle_id}/domains
```

Two identifiers are involved, and their prefixes tell them apart. The path parameter `bundle_id` names the Bundle and begins with `capp_`. The rule that the call creates receives its own `id`, which begins with `apr_`.

The request body has two parameters. `action` decides what happens to the covered requests: `{"type": "allow"}` lets them through, and `{"type": "block"}` refuses them. `match` decides which requests are covered. It holds `hosts`, plus the optional fields `methods`, `path_patterns` and `ports`.

A successful call returns a `BetaClaudeTagBundleDomain` object. Its `type` is `"bundle_domain"`, and it carries `id`, `action`, `bundle_id` and `match`, along with the date-times `created_at` and `updated_at`. It also has a boolean, `read_only`, which is true when this API cannot update or delete the rule.

The reach of a rule has two limits. First, in an Anthropic-hosted environment a Bundle Domain does not apply to Claude's fetch tool, nor to API requests and Git operations on GitHub. Second, a block is not necessarily final, because a Bundle attached closer to the channel can override it.